**The waits and the limits: numbers to know for connector sign-up in Claude**

Sign-up from a connector shows a **Continue with Claude** dialog box to people who add your connector. It belongs to signing in with Claude, a beta service, and involves an OAuth app managed in the Claude Console.

**2 hours: the dialog box appearing.** When it's missing, first confirm that Anthropic turned it on. If that happened less than 2 hours ago, wait and retry. Past that point, look at the person's account, the connector, or where the person connects.

**About 2 hours: the dialog box going away.** If a test from your listing fails, ask Anthropic support to switch the dialog box off while you fix the cause. To retest as a new user, remove the connector from Claude, delete the test account in your product, and log out.

**A few minutes: opening an approved app.** People outside your Console organization see "Can't sign in to" your app while **Who can link** is limited to your organization. Open the app to other people, and if Anthropic has approved it, anyone can sign in after a few minutes.

**10 test users: opening an unapproved app.** Only test users can sign in until approval, and other members lose sign-in. Adding members as test users in the same save keeps up to 10 of them.

**10 connectors: submitting at publish time.** The publish dialog might display **Include your connectors**, which accepts up to 10 connectors whose servers use the app's client ID and submits them right after the app. Test each first.

**No guaranteed gap: approval to dialog box.** With included connectors, Anthropic can turn the dialog box on as soon as it approves the app. Include them only if everyone can get your sign-in button once the status is **Active**.